Preservation of customer content by Anthropic has two published reasons under Access Transparency on Claude Platform, and events on the Compliance API Activity Feed state the reason in their `reason_code` field. When the content was kept during a policy-violation investigation by Trust and Safety, the field reads `policy_violation_investigation`. When the content was kept to serve as evidence for a child safety (CSAE) report, the value is `csae_report`.